**Q: Once AI has helped build a feature and it's out the door, who's on the hook? Does AI Fluency for Builders deal with that?**

You are, and the course addresses it under Diligence, one of the four competencies in its 4D Framework. In the lesson module "Tying it all together," the Claude Academy course AI Fluency for Builders teaches you to own what you ship, starting with whether it should exist at all and continuing through whether it serves users after launch. You learn to make one of three calls: ship it, fix it or stop it. Feedback loops and tests act as your safety net.